From a caregiver's application through to the billing of a shift, home care delivery has a full lifecycle, and covering all of it in one connected system is the goal that Zingage is working toward. Anthropic's customer story presents this as what comes next for the company. Zingage is an AI agent platform made specifically for home-based care, and it uses Claude for its reasoning layer.